A curriculum coordinator is testing a lesson-leveling tool in a setup that has no link to an outside standards database. She worries that the tool will stall or do only half the job.

The `k12-lesson-differentiation` skill from anthropics/k12-teacher-skills uses the Learning Commons Knowledge Graph connector when it is connected, and it is fully functional without it. That connector gives Claude access to academic standards across all 50 states and the progressions beneath them. It is included for all teachers using Claude for Teachers.

The skill settles the question early. In Step 0, its silent routing step, it tells Claude to check whether the connector's tools, such as `find_standard_statement`, are available in the conversation. The result of that check decides which path Step 2 takes. In the coordinator's setup the tools are absent, so the skill takes the path that works without them.